A "Financial Snapshot" standing alone on a page is the example Anthropic's equity research template gives of a layout to avoid; it should be integrated with the content around it. The same goes for a lone heading, or for one chart or one table occupying a page with nothing else. Such cases are called orphaned sections, and they are forbidden by `report-template.md`, the template of the initiating-coverage skill in the anthropics/financial-services GitHub repository.